**Design note: a research assistant on Claude Models on Google Cloud (Google managed)**

**Goal.** The assistant searches the web, edits notes, and returns answers with cited passages in a fixed format. It will call Claude through Claude Models on Google Cloud (Google managed), which Google operates on Agent Platform.

**Feature fit.** The offering supports the Messages API, prompt caching, thinking, tool use, citations and structured outputs, which covers the core of the design. Two more features come with conditions: Resumable Messages is in beta, and fast mode works on supported models only. The first version depends on neither.

**Tools.** Supported tool use includes six tools: bash, browser use, computer use, memory, text editor and web search. The assistant needs web search, the text editor and memory. Bash, browser use and computer use are available for later versions. Web fetch and code execution are not supported on this offering, so the design avoids both.

**Endpoint.** The project has no data residency requirement and wants the highest availability. That matches the global endpoint, the recommended type, which routes each request to any region with available capacity. The client gets the region value `"global"`, and direct HTTP calls use the host `aiplatform.googleapis.com`.

**Capacity.** Launch traffic is pay-as-you-go, which global, multi-region and regional endpoints all accept. Provisioned throughput is a separate question. Before planning on it, the team will open the chosen model's page from Google Cloud's "Anthropic's Claude on Google Cloud models" listing, which shows the endpoint types that offer it for that model.